The product lead for a parcel-tracking chat agent wants a yes-or-no answer: will reusing stored conversation prefixes make the agent worse? The developer is about to enable prompt caching on the Claude API and needs evidence.

Anthropic's test on tau2-bench retail (September 8, 2026, Claude Sonnet 5 at default effort) ran all 114 tasks three times each way, toggling only the cache breakpoints. The pass rate was 79.2% uncached and 76.0% cached, and no cached run beat any uncached run. Yet the gap was under 4 tasks, while identical cached runs ranged from 85 to 93 of 114 across days. The accuracy change was therefore too small to measure at that sample size. Cost per task fell 72%.

For the parcel agent, repeat the same configuration several times, record its spread, and compare the cached-versus-uncached gap against that spread.